The Windsor.ai for Local Business plugin for Claude can make changes as well as report. Its marketplace listing says it can answer Google reviews and publish local posts. It can also keep a business's hours, holiday hours, services and photos current. Each of these actions carries the same condition: the plugin carries it out after the user approves.